Once a week, a museum's audio-guide team runs a GitHub Actions job that asks Claude to draft exhibit captions. The developer has been pasting a long-lived credential into the repository's settings by hand, and would rather have each run prove who it is and receive access that expires soon after.

Workload Identity Federation (WIF) on Claude Platform fits this goal. Any GitHub Actions workflow run can ask GitHub's hosted issuer, `https://token.actions.githubusercontent.com`, for a signed identity token. With WIF, the workflow trades that GitHub token for a short-lived Anthropic access token, and the CI jobs present the access token when they call the Claude API.

Two tokens are involved, with different jobs. GitHub signs the first, which describes the run. The second is the Anthropic access token that results from the exchange, and it is the one that the caption job uses for its Claude API calls.